**Q: I turned off "Respond in all channels" for Claude Tag, so I assumed Claude was silenced in our Slack. A teammate says it still answers her DMs. Is that a bug?**

It's expected if she has connected a Claude account. Turning off **Respond in all channels** on the Claude Tag **Slack** page doesn't affect direct messages from members who have connected a Claude account. The same holds if your **Slack** page shows **Respond in channels** instead. A one-to-one DM from such a member is a separate surface and runs on that member's own account.

To stop those DMs, an Owner of your Claude organization can turn off **Allow direct messages**, found under **Edit** on the **Direct messages** row at `claude.ai/admin-settings/claude-tag`. That also stops group DMs.